Modifications and additions to an existing work are covered along with other original works of authorship, provided the Contributor intentionally submits them to Anthropic, PBC. The submission has to be meant for inclusion in, or documentation of, any product owned or managed by Anthropic, which is labeled the "Work." Material meeting these conditions is what the Individual Contributor License Agreement v2.2 for Claude for Legal names a "Contribution."